Marta maintains a recipe-planning app that calls the Claude API, and her team also uses Claude Code in the terminal and the Claude apps for chat. Each Monday she wants to see what changed, but she keeps finding only part of the picture in one place.

That happens because the updates are published in three places. The Claude Platform release notes, at platform.claude.com/docs/en/release-notes/overview, list changes to the Claude API, the client SDKs and the Claude Console, with the newest entries first. These are the notes that matter for her app's backend. Release notes for Claude Apps are kept separately, in the Claude Help Center. Claude Code updates are recorded in the changelog of the `anthropics/claude-code` repository on GitHub. Marta bookmarks all three, and on the platform page she reads from the top down until she reaches a date she has already seen.